**My agent loop assumes that Claude asks for one tool per response. Is that safe?**

That assumption isn't safe on the Claude API. With parallel tool use, Claude can make several tool calls in one response, so your loop has to be ready for more than one. You have two ways forward. The first is to support parallel calls, in which case the tool results that you send back must follow the formatting rules that keep parallel calls working. The second is to disable parallel calls, which the API allows. Anthropic's Parallel Tool Use documentation page gives the execution semantics, the result-formatting rules and the way to turn the behavior off.